"We'll run the usual model and adjust for whatever seems relevant," reads a first draft from a surgical research team. Their regulatory affairs colleague flags the sentence as too vague and points to Section 9.4.2 of the NIH Phase 2 and 3 protocol template in the clinical-trial-protocol skill of Anthropic's anthropics/healthcare repository.

For each primary endpoint, the template asks for the statistical procedure or procedures that will be used, giving multiple regression, repeated measures mixed models, logistic regression and Analysis of Covariance (ANCOVA) as examples. The covariates and factors in the model must be described. Investigators also provide their rationale for the covariates and explain how they will be selected to achieve a parsimonious model. A team that prefers to defer specifying covariates to the Statistical Analysis Plan (SAP) indicates that in Section 9.4.2. The surgeons name their procedure and justify each covariate.